Tomás is writing an agent for a job that lasts most of an hour, and he needs it to keep going and accept corrections along the way. StackBlitz met the same need in Bolt, its app-building tool, whose design system agent does research runs of 40 minutes to an hour and a half. According to Anthropic's case study, the hooks in the Claude Agent SDK made those runs feasible. The one it names is the stop hook, which gives the StackBlitz team three abilities: keeping an agent running across a long workflow, passing feedback back in, and changing the agent's trajectory mid-run. The case study describes these runs as a different kind of task from Bolt's typical five-minute prototype build.